The `daily-production-report` skill in the Claude for Manufacturing plugin colours the machines on its floor schematic by OEE (overall equipment effectiveness), using three bands. By default, Good is OEE at or above 75%, Watch runs from 60% up to the good line, and Poor is below 60%. All three are configurable. The plant sets the thresholds, and the skill supplies its defaults only until the plant has done so.